**Q: There are two domain lists for the Claude for M365 Office add-ins. Which one do I give my firewall team?**

Pick by how your users sign in and where inference goes. The Anthropic API list, labeled 1P, is for organizations whose people sign in with Claude accounts and whose requests go to `api.anthropic.com`. The third-party platform list, labeled 3P, is for organizations whose people sign in with Microsoft Entra ID and whose requests go to an LLM gateway, Amazon Bedrock, Google Cloud Vertex AI, or Microsoft Foundry. The two lists overlap but are not identical, so a company running Claude for Excel through Bedrock should hand over the 3P list, while a company using Claude account sign-in should hand over the 1P list.